**Phrasebook: translating vault and memory refusals into causes**

Code inside a `limited` cloud sandbox in Claude Managed Agents (beta) has restricted network access, and the Claude API refuses certain vault and memory calls from it. Each entry below pairs the opening words of a message with what it means.

**`The organization that sent this request is not allowed from this sandbox.`** (403) A vault or vault credential request carried a key that belongs to another organization.

**`Requests sent from a sandbox with restricted network access are not allowed to set`** (403) A vault credential request was stopped for what it placed in `auth`. In the C# and Go SDKs, look for `Auth`.

**`Requests sent from a sandbox with restricted network access are not allowed to use this endpoint.`** (403) The request tried to create or update a vault or a vault credential.

**`Requests sent from a sandbox with restricted network access are not allowed to validate a credential.`** (400) The request validated an `mcp_oauth` vault credential. Of the four vault messages, this is the only one sent with 400.

**`This credential's organization is not allowed from this sandbox or network.`** (403) Despite the word "credential", this is a memory message: a memory store, memory or memory version request used another organization's key.

**`Requests sent from a sandbox with restricted network access are not allowed to create, change or delete memory stores or memories.`** (403) Any other memory store, memory or memory version request that makes a change.

All six translate to the same action: make the call from outside the sandbox.